The morning summaries that Ruth, a clinic office manager, gets from Claude Cowork look different every day. Some run long, and she has started skimming past them the way she skims her email.

Two changes to the prompt help. First, Ruth names the sections she wants: on fire, due, waiting on me, and top three. That gives the briefing a fixed shape she can scan in thirty seconds. Second, she sets a length limit, so the briefing is something she actually reads and doesn't become another inbox. The suggested wording does both:

```
Tell me what's on fire, what's due, who's waiting on me, and the three things I should do first. Keep it under a page.
```